**Q: I added a one-line `instructions` string to Claude API compaction asking it to keep file names. Now the summaries seem to lose other important state. I thought my text was appended to the built-in prompt?**

It is not appended. Compaction, the server-side edit that summarizes a conversation and continues from the summary, has a default summarization prompt, and a custom `instructions` string replaces that prompt. Your single line became the whole summarization prompt, so the default's guidance no longer applied. Rewrite the string as a complete prompt that preserves the task-critical state the default would have kept, and include your file-name requirement as one part of it. Run your eval afterward to confirm that the agent still finishes tasks after a compaction.